To check whether a Claude model accepts PDF input, a program can read a `supported` boolean from the Claude API's beta Get a Model endpoint (`GET /v1/models/{model_id}`). The example response shows the entry like this:

```json
"pdf_input": {
  "supported": true
}
```

Matching flags appear for `image_input`, `structured_outputs`, `thinking`, `effort`, `batch`, `citations`, `code_execution`, `async_tools`, `server_tools`, `compaction` and `context_management`. All of these keys sit inside one object in the response, named `capabilities`.